**Handoff memo: what the next maintainer should know about our MCP setup**

You're taking over our self-hosted Claude Managed Agents server, for which we requested access through our Anthropic account team. Our agents use one Model Context Protocol (MCP) server, a service that gives them tools for reading and updating tickets in our issue tracker. Three things tend to come up.

**Where the credentials live.** Claude Managed Agents authenticates to MCP servers with vaults, which store the credentials that those servers require. Our tracker uses OAuth, so its tokens are in an `mcp_oauth` vault credential. That credential depends on encrypted storage: the server refuses it without an encryption key or a secret manager, and our Docker Compose install sets the key. Leave the token endpoint's exact hostname in `mcp.allowed_hostnames`. Without it, the server can't refresh the access token, and agents lose access once the token expires.

**Why an agent may work from part of a long ticket list.** The server shortens long MCP results. It can hold a result of up to 8 MiB while the model reads only some of it. When an agent's answer covers fewer tickets than a large query returned, consider shortening before you suspect the vault credential. Anything over 8 MiB is a different case: the response is refused and the model reads an error.

**Which setting reduces stored output.** If we want the server to keep less of each tool result, the value to change is `mcp.max_result_bytes` in the MCP server settings. A lower number means less is stored. Its job is limiting storage, so don't reach for it when the problem is an expired token or a host missing from the allowlist.